An infrastructure engineer at a shipping company inherits a shell script that retires old certificates on the team's MCP tunnel, and she wants to know what its one HTTP call is. The call goes to Archive Tunnel Certificate, a beta endpoint of the Claude Admin API:

```
POST /v1/organizations/tunnels/{tunnel_id}/certificates/{certificate_id}/archive
```

The method is POST, and the path names both the tunnel and the certificate being retired. Archiving takes that certificate out of the set Anthropic trusts for the tunnel.

She should also note that the endpoint is deprecated. `/v1/tunnels` on the Claude API supersedes it, and the Admin API route will be removed after a migration window. Her inherited script still runs during that window, but any new tunnel integration belongs on `/v1/tunnels`.